How many messages, people and conversations a chat project saw is answered by three fields from the Claude API's Get Chat Project Usage endpoint. Messages sent on the requested day are in `message_count`. Unique users are in `distinct_user_count`, which over a date range is an exact recount for the window instead of a total of daily figures. Unique conversations are in `distinct_conversation_count`, which turns null on aggregated rows when no distinct count can be computed. Together with `project_name` and the `claude_proj_...` value in `project_id`, they belong to an `AnalyticsProjectActivity` entry of `data`. Claude Enterprise and `read:analytics` are required.